**Q: Writing an onboarding checklist for new hires who will attach remote MCP servers to our Claude API project. What belongs under "prerequisites"?**

Two items belong there, and both come ahead of the connection instructions:

1. Review the documentation for the specific remote MCP server being added.
2. Confirm that the necessary authentication credentials are in hand.

With those finished, the new hire follows the server-specific connection instructions from the company that provides the server. A one-line definition may help newcomers: a remote MCP server gives remote access to services and tools through the MCP protocol, and developers reach it with the Anthropic MCP connector API. Add a reminder as well that only trusted servers should be connected, after a review of each one's security practices and terms.